# Troubleshooting: cancelling a Claude plan bought in a mobile app

**Problem:** You subscribed to Claude Pro, Max, or Ultra on your phone and can't work out where to cancel, or you have already deleted the app.

**Cause:** A Pro, Max, or Ultra subscription can be cancelled at any time, but only from the platform used to sign up. When the plan was bought through Claude for iOS, the iOS device handles the subscription and payment directly. When it was bought through Claude for Android, the Android device does.

**Fix for Claude for iOS, app still installed:** Open the side menu and tap the gear or your initials at the bottom. Tap "Billing," select "Manage subscription," and follow the cancellation prompts.

**Fix for Claude for iOS, app removed:** Use Apple's App Store resource titled "If you want to cancel a subscription from Apple," which has instructions for unsubscribing.

**Fix for Claude for Android, app still installed:** Open the side menu and tap the gear (or your initials or photo) at the bottom. Tap "Billing," then "Manage subscriptions," and follow the prompts in Google Play.

**Fix for Claude for Android, app removed:** Follow the Play Store resource titled "Cancel, pause, or change a subscription on Google Play."

The button labels differ slightly between the two apps: iOS shows the singular "Manage subscription," while Android shows the plural "Manage subscriptions."